**Identifying who sent a request to an MCP server**

Before an MCP (Model Context Protocol) server with user accounts can refuse a request for someone else's record, it has to work out which signed-in person is behind the request. That information travels in the OAuth access token that accompanies the request. A developer who reads it and sees `None` for every person hasn't yet set the value, because `None` is what everyone gets until it is set. The field to set and then read is `subject`.